The connector endpoints of the Claude Admin API have different scope requirements for reads and writes, where a scope is a named permission. Reads accept any one of three scopes: `read:connectors`, `read:org_audit`, or `read:compliance_org_data`. Writes need `write:connector_requests`. Anthropic announced these endpoints on December 9, 2026, in beta on Enterprise plans, and HIPAA organizations aren't included.